A parcel tracking service is expanding to new countries, and messages now arrive in several languages. The developer's plan is to translate everything first, or else train one sorter for each market. Either path means more systems to maintain.

Both workarounds are typical of traditional machine learning, which usually requires separate models or extensive translation processes for each supported language. Claude's multilingual capabilities let it classify tickets in various languages without either, which streamlines support for a global customer base. The developer can route the parcel service's tickets with Claude through the Claude API and skip the model per market. To check the outcome, measure routing accuracy across languages, aiming for no more than a 5–10 percent drop for non-primary languages. Language can also be a routing criterion in its own right.